A veterinary clinic owner is only starting to describe a receptionist opening, and Claude already asks how she wants the eventual offer letter delivered. It seems early to her.

The job-post-builder skill in Anthropic's Small Business plugin captures the offer delivery preference in Phase 1, its role intake, so that the right Phase 5 and 6 path is clear before any writing starts. There are two options.

With "Send via DocuSign", the skill opens DocuSign in Chrome, uploads the letter, sets up the envelope, and saves a draft for review before sending.

With "Word doc only", the skill saves the offer letter as a `.docx` and stops, and the user handles routing.

If the clinic owner prefers to hand the letter over herself, she picks the second. If she picks DocuSign, she gets a draft envelope to review first.